**I've been looking for a "move user" method for breakout rooms in the Zoom Android Meeting SDK. How do I shift someone from one room to another?**

Call `assignUser` a second time with the destination room. According to the Zoom plugin's breakout rooms reference (partner-built, in anthropics/knowledge-work-plugins), `assignUser(userId, newRoomId)` on the Android admin helper takes the user out of their old room. The admin helper, returned by the breakout room controller's `getAdminHelper()`, also provides `openAllRooms()`, `broadcastToAll()` for sending a message, and `closeAllRooms()`.

```kotlin
admin?.openAllRooms()

admin?.assignUser(userId, roomId)

// Move user between rooms
admin?.assignUser(userId, newRoomId)  // Removes from old room

admin?.broadcastToAll("Please return in 2 minutes")

admin?.closeAllRooms()
```